# How to add hand-written public API to the Anthropic SDK for Rust

REVIEW.md in Anthropic's anthropic-sdk-rust repository lists what reviewers report as "Important". These steps avoid the findings that concern new public items.

1. **List every addition in the pull request description.** A new public name, parameter or option left out of it gets reported.
2. **Follow `CLAUDE.md`.** Reviewers report a violation of that repository file and quote the rule that was broken.
3. **Check the casing.** In PascalCase and camelCase, write an initialism like a word, as in `ApiKey`, `AwsClient` and `UserId`. Let a product name that isn't an initialism keep its capitals, as `GitLab` does. A name is exempt if it overrides or implements an existing one, or is the same option on another client.
4. **Leave room to grow.** A public struct must be able to gain a field and a public enum a variant. Do not pass options by position, and give any trait method or closure that callers write a request or context type to grow in.
5. **Watch types from other crates.** One that appears in the public API is a finding when `CLAUDE.md` does not name it and it is not behind a Cargo feature.
6. **Guard duplicated lists.** If you hand-write a list of fields, variants or names that generated code also carries, and a missed member would cause a bug, add a tripwire test, meaning a test that catches the missed member.
7. **Trim comments.** Remove any comment that restates the code, and keep a comment on a non-public symbol to three lines or fewer.